**Why only one admin sees the option**

Two administrators at a publishing house compare screens. Both are adding a credential for Claude Tag, Claude in Slack, but only Marcus sees an option to point at a key held on the company's own machines. Lena wonders what she is missing.

The option is the **Use secret references from your self-hosted agent proxy** checkbox on the custom connector form. It lets a credential refer to an entry in the secrets file of a self-hosted Agent Proxy, which adds credentials to requests from self-hosted sessions. The checkbox shows when all of these hold:

- One of the organization's self-hosted environments has an Agent Proxy key that isn't revoked or expired.
- The person has permission to manage the whole organization.
- They are adding a credential to a bundle or replacing a bundle credential's secret.

Marcus has that organization-wide permission and Lena doesn't, which explains the difference.